**Background sessions stopping about a minute after agent view closes**

On macOS and Linux, Claude Code background sessions can stop roughly a minute after you leave agent view (research preview). This happens when no supervisor, the component that restarts sessions' processes, is running at the moment of exit. You may see a notice warning of it on the way out. Before v2.1.295, the exiting view launched a replacement supervisor itself; Claude Code v2.1.295 ended that. To keep the sessions from stopping, run `claude agents` again within that minute.